**Why Claude chats from Excel do not appear in Word on a Mac**

On a Mac, chat histories never carry over among Excel, Word, PowerPoint, and Outlook. Each of these apps runs in its own sandbox container, so Claude for M365 ends up with a separate data store per Office app. An app's container is organized into folders, one for each address. Inside an address folder, local storage is a per-address LocalStorage SQLite file, and the IndexedDB folder has a SQLite file for each database.